Three answers feed the most downstream skills in Anthropic's Small Business plugin: what kind of business the owner runs, the owner's three biggest headaches, and the tools already in use. For that reason a time-pressed owner is asked only those questions, numbers 1, 3 and 4 of seven, while the rest keep their defaults (visual pages for output, for example). The rule belongs to the onboarding checklist of the `smb-onboard` skill.